The scheduled callback pattern is the shortest service flow in the Android Contact Center examples of the partner-built Zoom plugin (anthropics/knowledge-work-plugins). It gets the service from `ZoomCCInterface`, initializes it with a `ZoomCCItem` keyed by `apiKey`, and shows the interface with `fetchUI()`. The example adds no listener and makes no `login()` call.

```kotlin
val service = ZoomCCInterface.getZoomCCScheduledCallbackService()
service.init(
    ZoomCCItem(
        apiKey = callbackApiKey,
        sdkType = ZoomCCIInterfaceType.SCHEDULED_CALLBACK,
        serverType = CCServerType.CCServerWWW
    )
)
service.fetchUI()
```